# Planning memo: four services, four answers on `budget_tokens`

Our platform group runs four services on the Claude API. All of them send `thinking: {type: "enabled", budget_tokens: N}`, which is extended thinking: we choose the size of the thinking budget ourselves. The alternative is adaptive thinking, `thinking: {type: "adaptive"}`, where Claude determines how much to think. Adaptive thinking reliably does better in Anthropic's evaluations, so it is our target wherever the model allows it.

| Service | Model | Does `budget_tokens` work? | Decision |
| --- | --- | --- | --- |
| Ticket triage | Claude Haiku 4.5 | Yes, and it is the only kind of thinking available | Keep it for now |
| Report drafting | Claude Sonnet 4.6 | Accepted, but deprecated | Schedule the move |
| Research trial | Claude Mythos Preview | Accepted | Consider the move |
| Code assistant | Upgrading from Claude Opus 4.6 to Claude Opus 5.6 | No after the upgrade: 400 error | Move in the same release |

**Ticket triage.** Claude 4.5 and earlier models have no adaptive thinking. The only route to it is migrating to a more recent model, and extended thinking stays in place until that happens.

**Report drafting and research trial.** Claude Opus 4.6, Claude Sonnet 4.6 and Claude Mythos Preview still accept extended thinking. The deprecation applies to the Claude 4.6 models, which puts report drafting ahead of the research trial in our queue.

**Code assistant.** This one has no slack. On Claude 4.7 and later models the API rejects `budget_tokens` with a 400 error, so changing the model name without changing the `thinking` field would break the service's requests.